**How much checking does a Claude Enterprise MCP tunnel need when it's spread over a Kubernetes cluster and a couple of Docker Compose hosts?**

By default, all of them get checked. Read the log of the stack's proxy, `mcp-proxy`, on every cluster and host, and have the member keep asking Claude to use the connector's tool until each log has gained a new `request completed` line. A `status` of `200` or `202` on that line is a pass. The one exception is a procedure that names the install to test, in which case you test that install. On the Docker Compose hosts, run this within 2 minutes of each call:

```bash
docker compose logs --since 2m mcp-proxy | grep "request completed"
```